Timing decides when a role assignment counts. If a self-hosted Claude Managed Agents server is already running when you assign its Azure identity a role, the change takes effect only with the next token that the server gets. So when your model gateway's Microsoft Entra ID app registration demands an app role, complete the assignment ahead of server start. This applies to servers whose `inference.credentials` block uses `supplier: azure`.